**Per-request schema generation: a latency pitfall**

Per-request schema generation means building a different structured outputs schema for each Claude API call, and it should be avoided where latency matters. Structured outputs compiles every new or changed schema, which costs a one-time wait, and a compiled schema remains cached only for a while after its last use. Schemas that keep changing meet that wait again and again. The remedy covers two things: hold the schemas stable, and hold the tool set stable as well.